**Finding personal skills that vanished from Claude Code**

When skill folders that you created in `~/.claude/skills/` are no longer there, they may have been moved to another directory. Claude Code versions before v2.1.280 could relocate personal skill folders because of a file named `manifest.json`, and the relocated skills stopped loading. The place to look is `~/.claude/skills/.trash/`, a subdirectory of the skills directory itself. Anything found there should be moved back before Claude Code deletes it.